Nobody ever switched Claude on in the harvest-scheduling Slack channel of a vineyard-management app; it was on for the whole workspace, and the channel followed along. The developer retiring the channel therefore assumes that there is nothing to turn off first.

Inherited counts as on. The Claude Tag API, in beta for Claude Enterprise organizations only, usually refuses to remove a channel while Claude is on there, even by inheritance from a value such as the workspace's. So the first of the two Terraform applies changes two things on the `anthropic_beta_claude_tag_slack_channel` resource: `deletion_protection = false` outside `settings`, and `enabled = false` inside `settings`.

One exception applies. With a restricted compliance configuration, removal works while Claude is on, so `enabled` is left as it is.

The second apply follows deletion of the resource block. It permanently deletes the channel's settings, sessions, memory, and other Claude Tag data.